The growth-pulse skill in Anthropic's small-business plugin warns against reporting CRM deal value as revenue. Weighted pipeline, a discounted figure for deals still open in the CRM, is a forecast, and placed beside real revenue in the same format it reads as money in the bank. The skill tells Claude to keep the figures apart and label the forecast every time, because owners plan hiring off them. Its good example reads:

```
Revenue — USD 86,400 (invoiced)
Pipeline — USD 128,000 open, weighted USD 41,000 (forecast, not booked)
```